Mariana runs development at a small animal rescue and spends her mornings clicking through Raiser's Edge NXT screens to answer simple questions about who gave what and when. She would rather just ask. The Blackbaud connector in Claude fits this need. It gives Claude secure access to Raiser's Edge NXT fundraising data, so she can look up donor profiles, review gift history, search events and draft personalized communications by typing ordinary sentences. Once the connector is set up, she can write "Show me the profile for Jane Smith, including her contact information and recent donations" and get the answer in the conversation. One limit applies: Claude only accesses data that her own Blackbaud account authorizes, so what she sees through Claude is bounded by what that account permits.